During a Google Workspace SSO/SCIM email mismatch, people in a Claude Enterprise plan or SCIM-provisioned Console organization may end up creating free personal Claude accounts without meaning to. An admin asks Claude's Support team to remove any such rogue accounts that already exist. To stop more from appearing, so that a person without a provisioned seat receives a clear error rather than landing on a personal account, the admin opens the organization's Identity and access settings and enables "Restrict organization creation".